While installing a Claude Enterprise MCP tunnel for a real estate listings tool, a developer realizes he stored the wrong secret where the setup token belongs. He overwrites it and assumes the matter is closed.

The mistakenly stored API key or token is still valid, and handling depends on what it is:

- **A connect token that an install uses:** replace the connect token instead of revoking it.
- **Any other key or token:** revoking cuts off its other uses, so look for those first, then have it revoked.

If it turns out to be a setup token for a different tunnel, it is listed on that tunnel's page, reached from **Organization settings > Tunnels** in claude.ai. Research preview tunnels are covered from release 3.0.0.